An organization may reach its model provider through an API key, a credential helper, AWS sign-in, an AWS profile, gcloud sign-in, or a Google credentials file, with users signing in neither to a bootstrap server nor with a Claude account. Claude Desktop then has no identity for the user, so its no-click sign-in to a managed MCP server takes the Windows account with no name comparison. It makes no attempt at all when several people have used Claude Desktop under that Windows account. The switch involved is **Auto-connect**, in version 20.10192.0 or later.